Questions about how a Zoom app authenticates and what it is authorized to do have a dedicated destination in the Zoom plugin found in Anthropic's knowledge-work-plugins repository. The plugin's Query Routing Playbook lists four signals for this kind of query: OAuth, scopes, S2S and token strategy. It gives "Authentication and authorization design" as the reason for the route. When Claude sees any of these signals in a developer's request, the skill it routes to is `zoom-oauth`.